**A colleague told me Claude's cached prompts last an hour out of the box. True?**

Not by default. A Claude API prompt cache entry created with `cache_control: { type: "ephemeral" }` has a default time-to-live (TTL) of 5 minutes. The TTL is how long the entry lives. Your colleague is probably thinking of the one-hour option, which you have to request explicitly with `ttl: "1h"` on the content block. This system block, written for the TypeScript SDK, sets no `ttl` and therefore gets the 5-minute default:

```typescript
system: [
  {
    type: "text",
    text: "You are an expert on this large document...",
    cache_control: { type: "ephemeral" }, // default TTL: 5 minutes
  },
],
```